**January 4, 2027 encryption change for Cowork shell commands**

The January 4, 2027 encryption change in Cowork concerns the shell commands that Claude runs in a virtual machine (VM) when a task runs on your computer. Starting on that date, those commands might not connect to servers that support only finite field Diffie-Hellman key exchange or DSA keys. One exception is PostgreSQL clients such as `psql`, which might connect to such servers without encryption instead.